**Q: I figure `HandleWindowsMoveMsg()` has to be called on both the video container and the share renderer in Zoom's Windows SDK. Yes?**

No, only the share renderer has it. In the Zoom Meeting SDK for Windows, the method that forces a re-present after the parent window moves is declared on `ICustomizedShareRender` alone:

```cpp
// On ICustomizedShareRender only
virtual SDKError HandleWindowsMoveMsg() = 0;
```

`ICustomizedVideoContainer` has no such method. The Custom UI architecture page of the Zoom plugin for Claude offers a probable explanation rather than a confirmed one: the video container likely handles window moves internally, or it uses the FLIP model (D3D11 with the DXGI flip model), which doesn't have the stale composition issue.